**Is there an Anthropic course on using Claude for research work, and how long does it take?**

Yes. Claude Academy offers "AI Fluency for Scientists (beta)", a structured program that teaches you how to approach your work in an AI-fluent way. It has 40 lessons and takes about 3 hours in total. Individual lessons run 2 to 7 minutes, so you can fit one into a short break. Most of them are hands-on exercises done inside Claude, where you paste prompts and look at what comes back. The course is marked as beta, and it offers no completion badge, so don't expect a credential at the end.